A network technician at a hospital has started scripting a Zoom connection check and is stuck on the settings. He wants to see what a working example chooses for the length of the test, the wait for a connection and the address involved.

The Zoom plugin in Anthropic's knowledge-work-plugins repository shows those choices in its Comprehensive Network Diagnostic Pattern, an example for the Zoom Probe SDK (`@zoom/probesdk`). Its config object has three fields:

```javascript
const config = {
  probeDuration: 120 * 1000,
  connectTimeout: 20 * 1000,
  domain: "zoom.us",
};
```

Here `probeDuration` is `120 * 1000`, `connectTimeout` is `20 * 1000`, and `domain` is the string `"zoom.us"`. These are the values that this example sets. The object goes to `prober.startToDiagnose` as the third argument, after `jsUrl` and `wasmUrl` and before the callback that receives stats, where `prober` is created with `new Prober()`.